An in-house lawyer defending a supply dispute asks how an assistant could know which events deserve the strongest marks on a timeline. Anthropic's claude-for-legal repository handles this in the `/chronology` skill. Its `--matter` mode, the default for in-house litigation counsel, has Claude read the matter's own file:

```
~/.claude/plugins/config/claude-for-legal/litigation-legal/matters/[slug]/matter.md
```

Here `[slug]` stands for the matter's identifier. From that file Claude takes the case theory, the key facts, the key dates and the pivot fact, which the skill uses for significance tagging. Claude also reads the default matter folder pattern from the plugin's configuration CLAUDE.md, which tells it where the documents for that slug live. Both come on top of the context that every run loads.